A data analyst is watching her first agent session scroll by when a warning about a lost connection appears roughly ten seconds in. She considers starting over.

Nothing is wrong. In the NVIDIA OpenShell sandbox quickstart for Claude Managed Agents (anthropics/claude-quickstarts), one `stream disconnected; reconnecting` warning at that point is expected. OpenShell reloads its settings about ten seconds after each start and closes open connections. Its log records this as `DENIED api.anthropic.com:443 [reason:L7 tunnel closed ... because policy changed ...]`, which is not a refusal.

A healthy run in the `start.sh` terminal begins with a line ending in `(creating)`, followed by one `dispatched tool` line per tool call. The agent's report is ready as soon as the tool calls stop. About a minute later the worker prints `session idle after end_turn; stopping`, and `on-work.sh`, the script that runs the worker in the sandbox, stops the sandbox.